**Q: Does Daloopa really advertise "zero hallucination"? A colleague told me so.**

Yes, your colleague has the wording close to exact. The Daloopa listing on the Claude marketplace says the connector "Provides a zero-hallucination foundation for any quantitative financial analysis in Claude." A hallucination, in AI usage, is a detail that a model produces without any real basis, such as an invented revenue figure.

Keep in mind whose claim this is: it appears on Daloopa's own marketplace listing, and it describes the data as a foundation for analysis. The same listing says the data comes from SEC filings, investor presentations and any public financial documents, and that every data point carries a hyperlink to the document it came from.